**Q: My agent already uses prompt caching. My guess is that cost-optimize can still find savings elsewhere. Is there evidence for that?**

There is. When Anthropic ran the Claude Code command /claude-api cost-optimize on SWE-bench Verified with Opus 5.5 as the baseline, it found that prompt caching was already applied. Savings came from setting effort to medium and constraining the agent's output to a few concise sentences, which together cut cost ~24%. OfficeQA Pro, from the same set of runs, shows other levers: cost-optimize applied the Batch API and trimmed oversized documents to their most relevant sections, reducing cost by ~72% with no significant change in the score.